At a craft brewery, one agent job tracks fermentation and another plans packaging. The developer wants a batch note written by the first to be visible to the second, and wants to tell afterwards which job changed it.

Attaching the same memory store to both Claude Managed Agents sessions does this. A memory store is a beta collection of text documents that appears as a directory in the sandbox. With `read_write` access, whatever the agent writes under the mount path is persisted to the store and stays in sync across sessions sharing it. Each write also yields a memory version, an immutable record of the change, attributed to the session that made it.

Timing differs on self-hosted sandboxes. There the directory is a local copy that the environment worker syncs, not a live mount, so the store and the packaging session see the note only at a sync.